Marta, a backend developer, types long bug descriptions into Claude Code and keeps realizing that the first words need a change. She has been holding the left arrow key until the cursor crawls back across the whole sentence, then holding the right arrow to return.

Two text editing shortcuts in the Claude Code interactive prompt remove that wait. `Ctrl+A` jumps the cursor to the start of the current line, and `Ctrl+E` jumps it to the end. She can press `Ctrl+A`, add "In the payments module," up front, then press `Ctrl+E` and carry on typing where she left off.

When her prompt has several lines, the two keys act on the current logical line: `Ctrl+A` goes to the start of that line and `Ctrl+E` goes to its end.